**Is there a way to hook Trainual up to Claude? We keep our company training in it and I'd like to ask questions about it without digging through it myself.**

Yes. The Claude marketplace lists a plugin called Trainual, which links your Trainual account to Claude. The listing sums up its purpose in one line: "Search your training, operations, and performance data." Once it is connected, you can ask Claude about that company data directly, and Claude searches Trainual for it. The listing has an "Add to Claude" button for setting it up. Bear in mind that what you can reach through Claude follows your own Trainual permissions.